# How to turn on Code Review for Claude Code for github.com repositories

Code Review for Claude Code posts findings on GitHub pull requests. It is enabled once for the whole organization on a Team or Enterprise plan, and it can't be used by organizations with zero data retention enabled. You need two things before you begin: the Owner or Primary Owner role in your Claude organization, and permission to install GitHub Apps in your GitHub organization. These steps apply to github.com. A self-hosted GitHub Enterprise Server (GHES) instance has its own guide, titled "Claude Code with GitHub Enterprise Server."

1. Open Organization settings > Claude Ship at claude.ai/admin-settings/claude-ship.
2. Turn on the switch under Review and click "Turn on." If a "Connect GitHub" window appears, click "Connect" and authorize Claude on GitHub. If the feature switches on immediately with no other window, your organization has already linked the Claude GitHub App or added repositories, and you add more with the "Add" button above the repositories table.
3. Follow the prompts to install the Claude GitHub App in your GitHub organization. It asks for read and write permissions on contents, issues, and pull requests.
4. Select the repositories to review. If one is missing from the list, check that you granted the app access to it during installation.
5. Pick a trigger for each repository in the **Review Behavior** dropdown.

Finish by opening a test pull request. With an automatic trigger, expect a check run named **Claude Code Review** within a few minutes. With the Manual trigger, start the first review by posting this comment on the pull request:

```
@claude review
```